A network technician, Aiko, has a tool that looks up one attendee's connection quality in a Zoom call. Now she wants it to show the quality figures for everyone in a meeting or webinar, and she wonders whether her existing permission already covers that.

According to the granular scopes reference in the partner-built Zoom plugin (in Anthropic's knowledge-work-plugins repository), single-participant and list calls for QoS, or quality of service, have separate OAuth scopes:

```
Get meeting participant QoS     dashboard:read:meeting_participant_qos
Get webinar participant QoS     dashboard:read:webinar_participant_qos
List meeting participants QoS   dashboard:read:list_meeting_participants_qos
List webinar participant QoS    dashboard:read:list_webinar_participants_qos
```

All four are listed with an `:admin` or `:master` suffix. Aiko adds the list scopes, such as `dashboard:read:list_meeting_participants_qos:admin`, and notes that they use the plural `participants`, while the single-participant scopes use `participant`.